**Q: What does it look like for users when Ping sends Claude one email for provisioning and another for login?**

In Claude Enterprise plans and Console organizations with SCIM provisioning through PingOne or PingFederate, people may see one or more of four symptoms:

- **"Account creation is blocked"**: the person authenticates via SSO, but Claude finds no matching provisioned account.
- **A free personal account**: if organization creation is not restricted, the person bypasses your organization entirely.
- **"Check which account you're signed in to"**: the SSO callback shows an email different from the one typed at login.
- **Claude Code authentication failure**: the Claude Code CLI reports an email mismatch error during the authentication flow.

All four can come from SCIM and SSO reading different user attributes.